**Q: I wrote a narrow AWS org policy exception for Anthropic's broker roles. Can I rely on the Console's test to catch a typo in the `anthropic-review-broker-` part?**

You can't. For Enterprise Frontier Safeguards (beta) customer-owned storage on Amazon S3, **Test setup** in the Claude Console never tries the `review` role. A pass therefore doesn't show that your exception covers Anthropic's IAM roles whose names start with `anthropic-review-broker-`. Read the policy yourself and check that it allows `sts:AssumeRole` and `sts:SetSourceIdentity` from roles under both prefixes, `anthropic-storage-broker-` and `anthropic-review-broker-`. Keep in mind that, although those two calls should be enough, Anthropic has seen **Test setup** pass only with the account-wide exception.